**Q: Who can resolve `grant_required`? Is it something I fix in code, or does it need a human at Anthropic?**

It needs your Anthropic account team, so contact them. A platform that offers Enterprise Frontier Safeguards (EFS) to its customers can get `grant_required` when it registers a customer's bucket together with that customer's user profile ID.

One code change is specifically ruled out: don't retry the registration without the user profile ID. If your registration logic has a fallback that strips fields and resends after a failure, make sure that it doesn't remove the user profile ID on `grant_required`. Have it stop there and flag the customer for someone to raise with the account team.